Three lines is the limit for a comment on a non-public symbol in the Anthropic SDK for Go, and a longer one earns an Important finding in review, the level listed alongside functional bugs. A comment that merely repeats what the code already says earns that finding as well. Both conditions belong to one entry in the `REVIEW.md` file of anthropics/anthropic-sdk-go.